**Q: UI evals for a commerce agent: what should they check?**

Interface evaluations, as described in Anthropic's "A guide to the anatomy of effective commerce agents" (September 2, 2026), should ensure three things. The right component is rendered, item caps are respected, and no internal identifiers appear in user-facing text. The guide adds that timeouts and empty results should be tested too, so the suite covers more than successful lookups. Interface evaluations are one of five eval types the guide lists for commerce agents, alongside core requests, context-dependent requests, safety and brand cases, and requests that belong to multiple capabilities at once.